Losing power partway through a long Claude eval should cost only the cases still in progress. On restart, the runner should pick up the remaining work, leave alone what is already on disk, and never write a second row for the same repetition that pairs one call's score with another call's transcript. Two design choices deliver this: writing rows incrementally as cases finish, and making resume idempotent on (case, rep).